**Two consequences of adding a presentation extension**

Anyone adding a vertical UI component, a `PresentationExtension`, to an agent built on anthropics/commerce-agents has two effects to account for. One concerns caching: the extension's bytes become part of the cached tool list, which the commerce-prompt-caching skill covers. The other concerns naming: the tool name must not match that of a built-in presentation component, such as `present_metrics` for a merchant agent. A colliding name is rejected, and the check is made by `build_tools`.